Anthropic's Founder's Playbook, a guide to building an AI-native startup, opens with the claim that "AI is reshaping how startups are built." It offers two signs of the change. Founders who have never written a line of code are shipping production applications today. And the lean 10-person unicorn (a unicorn being a startup valued at a billion dollars or more) has, in the guide's words, "gone from scrappy underdog story to deliberate plan of action."